**Q: How should a retry layer handle 5xx responses from the Zoom REST API?**

The Zoom plugin's common-errors reference, in Anthropic's `knowledge-work-plugins` repository, gives a separate action for each of three server errors. For `500 Internal Server Error`, a Zoom server error, retry with exponential backoff, lengthening the wait after each failed attempt. For `502 Bad Gateway`, a gateway error, retry after a delay. For `503 Service Unavailable`, which the reference describes as the Zoom service being down, check Zoom's status page at status.zoom.us and retry later. All three call for retrying; the 503 case adds the step of looking at the status page.